**I'm new to Claude Code, and a line about transcript saving is stuck under the box where I type. Do I have to stop working?**

No, the session keeps working. That persistent line below the input box is a session saving warning, which Claude Code shows when it isn't saving your session transcript to disk. The risk comes later: the session may be missing when you look for it with `--resume`.

The wording tells you the cause. `Transcript writes are failing` means writes to the transcript file are hitting an error such as a full disk. `Transcript saving is off` names either the `CLAUDE_CODE_SKIP_PROMPT_HISTORY` environment variable or an inherited `CLAUDE_CODE_CHILD_SESSION` marker.